Three agents each score the same grant proposals and save their notes to disk, and the design assumes that none of them sees another's scores. In a Claude Managed Agents (beta) dynamic workflow run, that assumption holds only if the prompts tell each scorer to stay out of the other scorers' files. Separate threads do not hide the notes, for the reason that all threads of a run share the session's container and files.